**Showing a skill's value in its description**

One way to make a Claude skill's value clear is to name the workflow, spell out what it handles, and only then give the phrases that should bring it into use. A customer onboarding skill can say that it covers account creation, payment setup and subscription management from end to end, followed by user phrases like "onboard new customer" or "set up subscription". Anthropic uses exactly this shape in the PayFlow sample, its example of a good description with a clear value proposition in "The Complete Guide to Building Skills for Claude".